**Calling Claude models numbered 4.6 or lower on Bedrock from Rust**

Rust programs that use Claude Opus 4.6, or any model numbered 4.6 or lower, on Amazon Bedrock's `bedrock-runtime` endpoint must send the `anthropic-version` header with the value `bedrock-2023-05-31`. Routing makes no difference: `global.anthropic.claude-opus-4-6-v1` and the US regional `us.anthropic.claude-opus-4-6-v1` both need it.

```rust
use anthropic::platforms::bedrock;

let client = bedrock::ClientBuilder::from_env()
    .region("us-west-2")
    // Required for models numbered 4.6 or lower
    .default_header("anthropic-version", "bedrock-2023-05-31")
    .build()?;
```

The header is set during client construction, next to the region, by calling `.default_header` on `bedrock::ClientBuilder`.